Omar's agency inspects encrypted traffic at the network edge. A developer's login fails at the end with `Could not verify the gateway's TLS certificate`, and Omar is about to follow the advice printed in the message.

For Claude Code on Claude for Government (early access), this error means that Claude Code doesn't trust the certificate's issuer, such as the agency's TLS inspection. The issuer's root certificate has to be added, but not where the message says. Omar has two correct places: the device's certificate store, or a certificate bundle that `NODE_EXTRA_CA_CERTS` names in the managed settings. That variable is in the `env` block, where the sample settings leave it empty:

```json
"NODE_EXTRA_CA_CERTS": ""
```

Values for the same keys in a user's own settings cannot override the managed ones. After adding the root certificate, Omar has the developer restart Claude Code.